To tailor Claude to a particular role, team or company, you can add one package that contains skills, connectors and sub-agents together. Claude Cowork calls this package a plugin. There is no need to add it separately for chat, Claude Code and Cowork, because a plugin you add is stored with your account and works in all three.